**A connection or certificate error appears after Claude Code started normally**

When Claude Code launches without complaint and a request then fails with a connection or certificate error, a wrong proxy address or a bad certificate path is a possible cause, because that is how these mistakes usually come to light. A clean start is therefore not proof that the network settings are right. The failure that does block startup is an unparseable proxy URL, set in the shell or in `~/.claude/settings.json`. In that case launch halts, and the error message identifies which variable holds the faulty value.